# Troubleshooting: identity attributes missing from Claude apps gateway telemetry

These entries cover OpenTelemetry data from Claude Code, Claude Desktop and Cowork sessions signed in through the Claude apps gateway.

**Some terminal events have no `user.id`, `user.email` or `user.groups`.** The Claude Code CLI reads these three values from the JWT that the gateway issues, in sessions signed in through `/login`. Events logged before the developer signs in carry no such identity.

**No Desktop or Cowork export has `user.email` or `user.groups`.** Check versions. Both attributes need Claude Code v2.1.265 or later on the gateway server. `user.groups`, the comma-separated list of identity provider (IdP) groups, additionally needs Claude Desktop 1.24012 or later on each developer's machine.

**One user lacks `user.groups` on Desktop and Cowork but has it in the terminal.** The gateway drops the attribute instead of truncating it in two cases: the list exceeds 255 characters after percent-encoding, or a group name includes a comma or an equals sign. That user's terminal sessions keep reporting the complete list.

**`enduser.sub` is missing for everyone.** This attribute holds the `sub` claim your IdP issues for the user, a value that survives an email change. It needs Claude Code v2.1.274 or later on the gateway server.

**`enduser.sub` is missing for one user.** Inspect that user's subject. The gateway omits the attribute when the subject runs past 255 characters once percent-encoded, or when it contains a space, a character outside printable ASCII, or any of `,` `;` `=` `\` `"` `%`. The user's other Desktop and Cowork attributes are unaffected.

**Where the attributes go.** They travel only to destinations your organization configures and are never sent to Anthropic.